A developer whose Claude Managed Agents session has paused on its spend cap might expect to send a "please continue" message after adding budget. That step is unnecessary. The platform returns the session to `running` automatically, and the agent carries on with the interrupted turn without a new `user.message`. The one condition is that the new cap exceeds the list cost already consumed. What triggers the restart, in the `managed-agents-2026-04-01` beta, is the budget raise itself: a higher `max_list_cost` passed to `sessions.update`.